The PubMatic listing in the Claude marketplace, which presents the PubMatic MCP (Model Context Protocol) connector, names four tools:

- `deal_management`
- `deal_troubleshooting`
- `publisher_reporting`
- `sites_and_adtags`

The same listing states that available tools depend on the user's PubMatic account type and that the connector shows only the tools the authenticated account is entitled to, so what a given user sees in Claude follows from the account that was connected.